A user who has a MongoDB connection string and wants to reach that deployment from Claude can do so through a self-managed MongoDB MCP Server. The Claude marketplace plugin that takes this route, and whose listing says it works with any MongoDB deployment, is named MongoDB (Self-Managed MCP). Its page is claude.com/marketplace/plugins/mongodb-self-managed-mcp.